**Q: What can I read from a virtual background entry in the Zoom Video SDK for Windows?**

Four things: its file path, its name, its type and whether it is selected. A virtual background entry is an `IVirtualBackgroundItem`, and the Zoom plugin, a partner-built Claude plugin in Anthropic's `anthropics/knowledge-work-plugins` repository, lists its methods in the Windows API reference. The image's path comes from `getImageFilePath()` and its name from `getImageName()`, both returned as `const zchar_t*`. Calling `getType()` gives a `ZoomVideoSDKVirtualBackgroundDataType`. The selection state comes from `isSelected()`, which returns a `bool`.